`allow_member_data_export` is the update type under which the Claude Compliance API logs a change to an organization's per-member self-serve data export setting. It appears as an entry in the `updates` array of a `ClaudeOrganizationSettingsUpdated` activity, returned by `GET /v1/compliance/activities`. The optional fields `current_value` and `previous_value` give the setting after and before the change, each as a boolean or null.

```json
{
  "type": "allow_member_data_export",
  "current_value": true,
  "previous_value": false
}
```